**A 400 error about `thinking.type.enabled` on Claude Sonnet 5.5**

A Claude API call to `claude-sonnet-5-5` may fail with a 400 `invalid_request_error` and this message:

```
"thinking.type.enabled" is not supported for this model. Use "thinking.type.adaptive" and "output_config.effort" to control thinking behavior.
```

The cause is the legacy manual-budget form of extended thinking, written in Python as `thinking={"type": "enabled", "budget_tokens": N}`. To fix the request, remove the budget, switch to adaptive thinking with `thinking={"type": "adaptive"}` so that Claude Sonnet 5.5 chooses how much to reason, and set the depth through `output_config={"effort": ...}`.